An elevator maintenance company wants to know which Claude plugins run something automatically on an event and which ship a command-line tool. Its developer searches description text for clues and finds blanks.

The `components` field in the Claude Enterprise Plugins API lists what the served version contains. Each entry has `type`, `name`, and `description`. Entries arrive in the type order `skill`, `mcp_server`, `command`, `agent`, `hook`, `cli`, and then by name.

Filtering on `type` answers the question. For a `hook`, `name` is the event it runs on. For a `cli`, it is the executable's name. For an `mcp_server`, it is the server's key in the manifest. The blanks are expected, because `description` is always `null` for those three types. When components were not recorded, the whole field is `null`, so the code must check before looping.